# Design note: where Anthropic's BAA stops for outward-facing Claude Enterprise features

Several Claude Enterprise features can be used in a HIPAA-ready organization while part of what they do sits outside Anthropic's Business Associate Agreement (BAA). For these features, availability and coverage have to be checked separately.

Three of them share one limit: the BAA does not cover sending data to third parties through them. They are MCPs / Connectors, Enterprise Search (also called "Ask Your Org"), and Claude in Chrome. Each is available to use. In each case, an administrator who enables the feature is responsible for ensuring that the workforce uses it in compliance with applicable legal obligations. Claude in Chrome has a further property: it is off by default in organizations that have enabled HIPAA, and it stays off until an Owner enables it in **Organization settings > Claude in Chrome**.

File creation and code execution is handled differently. The feature itself is an Eligible Service, meaning a covered one, under versions of the BAA accepted after 12/2/25. That coverage excludes network access and the use of external websites.

Claude for Microsoft 365 has a limit based on release stage. Enterprise members can use it, but some of its features are in beta, and those are not covered by the BAA. Administrators who turn it on carry the responsibility for their workforce using it in line with applicable legal obligations.